**A push to the plugin's Git repository**

A push to the Git repository is how an organization on a Team or Enterprise plan releases an update to a Claude plugin it built and rolled out. Delivery after the push depends on the rollout route. With organization settings on claude.ai, which put the plugin on members' accounts for chat and Cowork, members get the new version after the marketplace syncs. With Claude Code managed settings, which install the plugin on developers' machines, Claude Code updates it when auto-update is on for that marketplace. A marketplace is the repository that lists the plugin.